**`clear_tool_results_above_tokens`**

`clear_tool_results_above_tokens` is a setting used by `shopping_agent_runtime`, the Messages API turn loop for the shopping agent in anthropics/commerce-agents. When it is set, each model call also asks the API to clear old tool results from the API's copy of a long conversation. The mechanism is server-side context editing, so the message list that the host application stores is untouched.